Dmitri fixed his Opus version some time ago and keeps a calendar reminder to see whether his Google Cloud project has gained a newer one.

Claude Code's startup model check does this for him on Google Cloud's Agent Platform (formerly Vertex AI). At launch, Claude Code verifies that the project can use the models it plans to run. If he pinned an older version and the project can invoke the newer one, it prompts him to update the pin. When he accepts, it writes the new model ID to his user settings file and restarts.

Some pins get no prompt: those in the `env` block of managed settings and, on v2.1.354 or later, those in the `env` block of project, local or `--settings` settings, or whose `VERTEX_REGION_CLAUDE_*` variable names a region other than `global`, his default region or the newer version's region.